The location of the work is what usually decides which kind of connector to set up in Claude. If the material is in an internet-hosted service like Slack or Notion, the type to look for is, in most cases, a web connector. If the material is a set of files or a tool on the user's own computer, the usual answer is a desktop extension, the connector type that runs on that machine through the Claude Desktop app.